The "Mapping Your Current AI Use" exercise, from Claude Academy's AI Capabilities and Limitations course, has learners list tasks they have used AI for and asks them to be specific about each one. Its own example contrasts two entries: "drafted a client email explaining a project delay" tells the learner something, while "Writing" does not.